**Short-lived JWTs with extra claims from Claude Managed Agents**

A developer writing verification code for an OAuth token endpoint may wonder how long Anthropic's signed assertion stays usable, and whether an unexpected claim is grounds for rejection. The lifetime is 45 seconds at most, counted from issue. A claim the server has never seen should simply be skipped. Both rules describe the workload authorization grant, the beta token format (access by request) through which agents in Claude Managed Agents obtain access tokens for an MCP server.